A new associate finishes setup and asks what she can actually type. The cold-start interview of the ip-legal plugin, from Anthropic's claude-for-legal repository, presents six commands:

- `/ip-legal:clearance` runs a knock-out search on a proposed trademark, with a confidence call.
- `/ip-legal:infringement-triage` runs a potential infringement through the user's enforcement posture for take-down vs. cease-and-desist vs. monitor.
- `/ip-legal:fto-triage` does freedom-to-operate analysis, checking a proposed product against prior art.
- `/ip-legal:cease-desist` drafts a takedown or cease-and-desist, with escalation routing.
- `/ip-legal:oss-review` assesses open-source license obligations against house positions.
- `/ip-legal:portfolio` shows what is due across trademark and patent renewals.

With a client's knockoff complaint on her desk, the second command fits. The plugin's README says every output is a draft for attorney review, not a legal conclusion.